**A pairing session on Python browser hooks**

Two developers are extending `MyBrowser`, their driver for the beta browser toolset in the Anthropic Python SDK. The driver operates the browser, and members are the actions Claude calls on it. This is on the screen, with `log` and `redact` being their own code:

```python
import time


class TracedBrowser(MyBrowser):
    def execute(self, context, name, input):
        started = time.monotonic()
        result = super().execute(context, name, input)
        elapsed_ms = (time.monotonic() - started) * 1000
        call_id = context.tool_use.id if context.tool_use else "-"
        log.info("%s %s %.0fms", call_id, name, elapsed_ms)
        return redact(result) if name == "get_page_text" else result
```

**Priya:** Walk me through the timing.

**Tomás:** I read `time.monotonic()`, let the parent's `execute` do the work, and log the member name with the elapsed milliseconds. The `if context.tool_use` test covers a missing `tool_use` by logging a dash as the call ID.

**Priya:** The last line changes what comes back?

**Tomás:** For `get_page_text`, yes. Code below the `super()` call is an after hook. It receives the result and may return another one, so page text goes through our `redact` function.

**Priya:** Could we adjust the input the same way, above the `super()` call?

**Tomás:** A before hook can change the input. Order matters, though. The URL policy, the file policy and `confirm` have all run by that point, and the SDK does not check the changed input a second time. A URL we substituted there would reach the driver without the policy seeing it.

**Priya:** Anything before we ship?

**Tomás:** Overriding `execute` makes the SDK count every member as implemented, so we disable the ones we can't serve in the `configs` constructor option.